A home-renovation estimator works out its sequence of jobs while reasoning, writes none of it in its visible reply, and then asks a stronger model for input. The guidance that comes back reads as if no sequence existed.

Claude's advisor tool (beta, header `advisor-tool-2026-03-01`) has limits on thinking in both directions. The advisor, the higher-intelligence model being consulted, reads the text that the executor (the working model) has written so far in the turn, but it can't be relied on to see the executor's thinking blocks. A plan that exists only in thinking might never reach it. Going the other way, the executor gets only the advice text, without the advisor's thinking.

Since visible text is part of the transcript that the advisor reads, the developer can prompt the executor to write its job sequence as ordinary text before calling the advisor.